**Q: Who runs the MCP Financial Services Interest Group? I'd like to find them on GitHub.**

Two Facilitators lead the Financial Services Interest Group (FSIG) of the Model Context Protocol (MCP) community, and both are serving the initial term. One is Sambhav Kothari of Bloomberg, whose GitHub handle is @sambhav (https://github.com/sambhav). The other is Peder Holdgaard Pedersen of Saxo Bank, who is @PederHP on GitHub (https://github.com/PederHP). Facilitator is the title for both leadership roles in this group, so that is the word to look for when you want to know who leads FSIG.